# Agenda for an account team call about end customer ZDR on cloud platforms

Book this call if you serve Claude through a cloud platform and Anthropic told you that your end customers apply to it directly for zero data retention (ZDR) on Covered Models. Hold it **before** your admin accepts the Platform Zero Data Retention terms, because the account team might need to set up access first.

**1. The Claude API organization.** User profiles and enrollment links, the links end customers apply from, are still created from an organization on the Claude API, whichever cloud carries your traffic. If you have no such organization, raise it here.

**2. Linking, by platform.**

- *Claude Models on Google Cloud (Google managed):* you need linked Google Cloud projects. You can't unlink them yourself, so settle which ones you're linking beforehand.
- *Amazon Bedrock:* you need linked AWS accounts, and these can't be unlinked by you either.
- *Microsoft Foundry:* ask the account team to link your Foundry organization.

**3. Routing approved traffic.** On all three platforms, ZDR can cover the whole account, project, or subscription. Ask how to send requests from approved end customers. On Claude Models on Google Cloud (Google managed), name the project that serves end customers who aren't approved, because ZDR must stay off it.

**4. Later escalations.** You may return with a user profile whose `data_retention_exemption.status` isn't `active` although the end customer is approved. The account team can have Anthropic check that profile. Make that request last, after questioning the end customer about the application and the profile link and after verifying your own setup.